Internal support channels for an enterprise Claude Cowork rollout come in four recommended forms. The first is a dedicated communications channel for questions, tips, and troubleshooting, where champions (enthusiastic adopters who help their peers) are active daily during the first month. The second is weekly office hours with champions. The third is IT helpdesk routing for Claude Cowork issues, kept separate from general claude.ai support if possible, with clear escalation paths for breakages and for requests for access or more usage. The fourth is monthly user groups where teams present useful skills or plugins.